**Why the workspace header goes missing on PHP tool runner calls**

A workspace header configured once on a Claude API PHP client can be absent from requests made by the tool runner or by the Managed Agents methods. Those methods supply additional headers of their own, and their set replaces the client's set. A header added by a middleware, a function that modifies outgoing requests, does reach them. The setting to avoid for `anthropic-workspace-id` is therefore the client's `extraHeaders`.